Something for Claude to call is needed at the private end of an MCP tunnel (Claude Platform, research preview), and the quickstart supplies a short Python script. It imports with `from mcp.server import MCPServer`, builds `mcp = MCPServer("hello-server")`, and defines `hello(name: str = "world") -> str` under `@mcp.tool()`, returning `f"Hello, {name}!"`. Serving starts with `mcp.run(transport="streamable-http", host="0.0.0.0", port=9000, stateless_http=True)`. The container installs the dependency first and then launches the script, `hello_server.py`:

```yaml
command: sh -c "pip install --quiet mcp && python hello_server.py"
```